Patients keep reaching the wrong desk at a dental practice, and the practice manager asks a contractor to document how incoming calls travel through their Zoom phone setup without changing anything.

The contractor consults the Classic OAuth Scopes reference in the Zoom plugin from Anthropic's knowledge-work-plugins repository. It associates the routing reads with `phone:read:admin`, a scope (named permission) described as "View all users' phone information". Call queues are covered by List call queues, Get call queue details, List call queue members and Get call queue recordings. Auto receptionists are covered by List auto receptionists, Get an auto receptionist, Get an auto receptionist policy and Get auto receptionist IVR. The same scope lists reads for shared line groups, shared line appearances, call pickup groups, monitoring groups and directory backup routing rules, plus Get call handling settings. With that scope, the contractor's script can read these objects for the write-up.